On a bike courier dispatch tool, the prompt tells Claude to write "LOOKUP:" followed by a city whenever it needs conditions on the road. The developer scrapes that line out of the reply and wants a more formal way to declare the function and its argument.

The Claude Messages API has one: a tool definition inside the request's `tools` array. Each definition has three fields. `name` identifies the function, `description` says what it does, and `input_schema` spells out its arguments. The schema is an object with `type`, `properties` for the individual arguments and `required` for the ones that must be present.

```json
{
  "name": "get_weather",
  "description": "Get current weather for a location",
  "input_schema": {
    "type": "object",
    "properties": {
      "location": {"type": "string", "description": "City name"}
    },
    "required": ["location"]
  }
}
```

Here the single argument, `location`, is a string and is mandatory. The array travels in the body of a POST to `/v1/messages`, for example with model `claude-opus-5-6`.